Comparing Dutch energy contracts from inside a chat is the stated purpose of a Claude marketplace plugin whose Dutch tagline reads "Vergelijk en bespaar op je vaste lasten". In English the phrase means compare and save on your fixed costs. The plugin is called Overstappen.nl, and its listing says that the contract comparison takes place directly in the user's chat.